# Models and capabilities in the Anthropic TypeScript SDK, October to November 2026

Across a few releases, the Anthropic TypeScript SDK gained new model identifiers, richer model metadata and new request options.

## Model identifiers

`claude-haiku-5-5` was added in version 0.132.0 (2026-10-07), together with typed tool calls for the computer and browser toolsets. A month later, version 1.7.0 (2026-11-09) added two more models, `claude-fable-5-2` and `claude-mythos-5-2`.

## Describing a model

The `/v1/models` endpoint returns model objects, and model capabilities describe what a model supports. Version 0.132.0 expanded both. The endpoint received lifecycle stage fields and a filter on them, and model objects received `line`. Model capabilities began covering web search support and code execution support, and `disabled` joined their thinking types. A further thinking type, `between_tools`, was added to model capabilities in 0.135.0 (2026-10-15).

## Speed on Messages

Version 0.135.0 also added a `speed` parameter to Messages, along with `usage.speed`. On the administrative side, that release started returning a Console organization's usage-tier spend cap as a spend limit that is read-only.

## Related Managed Agents changes

Two releases from the same period extended Claude Managed Agents. In 0.132.0, the `web_fetch` tool config gained `url_sources`. Two days later, 0.133.0 (2026-10-09) brought workflows, multiagent configuration and thread status filtering.

A developer who wants `claude-haiku-5-5` and the `speed` parameter both present in the SDK needs 0.135.0 or later, since the parameter arrived after the model identifier.